Older and newer data can sit under different keys after you introduce your own key at Anthropic. The earlier chats, files, and sessions keep their existing encryption under Anthropic's key, with no re-encryption taking place. Your key covers only what is written once it has taken effect. That dividing line exists because customer-managed encryption keys (CMEK) are not retroactive.